Contract review, redlining, extraction and drafting are the time-consuming document jobs that, by Anthropic's account, law firms and in-house legal teams handed to Claude Cowork during the months leading up to one of its webinars. The claim appears on the page for that on-demand session, which is called "How legal teams put Claude to work."